If two setup tokens were created for one Claude Enterprise MCP tunnel, the revoke-and-compare steps are done twice, once per token, and if none was ever created, they aren't done at all. The comparison exists because revoking a token leaves behind any certificate authority (CA) that the token put on the tunnel. To spot such a leftover, collect the CA fingerprints from the tunnel's installs and ask an Owner to match them against **Certificates** on the tunnel's page.